**`attributionProject`**

`attributionProject` is a Claude Code setting, supported from version 2.1.327, that names the billing group of a session. The support is meant for one kind of setup: Claude apps gateways that set `admin.billing_group_tag`. The two names belong to different sides, since `attributionProject` is the Claude Code setting and `admin.billing_group_tag` is what the gateway sets.

```
attributionProject
```